A genealogy assistant traces family lines through archive tools. Its first version drafted a five-search plan up front and ran it to the end, even when the second search showed that the surname had been spelled differently before 1900.

Interleaved thinking on Claude Platform addresses this. It is thinking that happens between tool calls: once a tool returns, Claude can reason about the result before it makes the next call or answers. Each step builds on what the last result showed, so the agent can revise its plan as records come in.

The feature is part of adaptive thinking and is on by default in the Messages API. With a supported model such as Claude Opus 5.6, the developer can set `thinking={"type": "adaptive", "display": "summarized"}` to read that reasoning, and sends each response back whole, thinking blocks included, with the next tool result.